To get a tunnel for a local test in which Claude calls a private MCP server, four choices are made in the Claude Console. The workspace is picked in the sidebar, as a tunnel has a single owning workspace. The **New tunnel** button is clicked. The tunnel is given a name. Finally, **Set up programmatic access** is left switched off, which matches the quickstart's manual credential provisioning. All of this happens on the MCP tunnels page (research preview on Claude Platform), located at `platform.claude.com/workspaces/default/resources/mcp-tunnels`.